**Reading "N/A" and "Not sooner than" in the Claude model status table**

*`claude-opus-5-6` shows "N/A" in one column and "Not sooner than December 21, 2027" in another. Missing data?*

Nothing is missing. That's how Active models appear in the status table on Anthropic's model deprecations page. Active means that the model is fully supported and recommended for use.

"N/A" sits in the Deprecated column because the model has no deprecation date. The "Not sooner than" text is in the tentative retirement date column and gives the earliest date rather than a fixed one.

Active is the state Anthropic advises running on. Deprecated models still function but are likely to be less reliable, so moving workloads to Active models keeps the highest level of support and reliability.